**An allow or deny verdict ahead of each governed prompt**

In a Claude Enterprise organization, a governed prompt sent from Claude Code, Cowork, or claude.ai can be made to wait for a decision from the organization's own AI security server before any inference takes place. The server either allows the prompt or denies it, and each denial shows up in the compliance Activity Feed. How failures are handled can be configured, and requests carry a signature. The mechanism is named Inference hooks, and its beta began on August 5, 2026.